Running an oversized Linux sandbox profile depends on timing and on two host features. For timing, the process that built the wrapped command must still be alive, and `cleanupAfterCommand()` must not have run yet, because it frees the profile. For the host, `/proc/self/fd` has to be readable, and either `os.tmpdir()` or, failing that, `/dev/shm` has to take an `O_TMPFILE` file. A host lacking them gets a wrap-time refusal stating why; there is no fallback to a named file. These are the requirements of the unnamed-file mechanism in Anthropic Sandbox Runtime (srt), which profiles that fit the command line never touch.